# Which command to run: a decision guide for the Eval-Driven Agent Development workshop

In Anthropic's Eval-Driven Agent Development workshop, a Claude Managed Agent generates slide decks and an eval scores them. A presenter walks participants through the commands in order; this guide matches each goal to its command once the environment and agent exist.

**You want a deck for one task.** Run `npm run create-slides -- technology`, where `technology` is the task. Behind the command, `src/create-slides.ts` opens a Claude Managed Agents session and downloads the pptx that results.

**You want decks for every task.** Run `npm run create-slides -- --all`.

**You want a score for one task or for all of them.** Use `npm run eval -- technology` or `npm run eval -- --all`. Either form grades with programmatic checks plus an LLM judge, which is a language model that assesses the deck.

**You are grading for the first time.** Add the `--baseline` flag so the score is stored as the baseline, the result that future runs are compared with:

```bash
npm run eval -- --all --baseline
```

**You are grading after a baseline is recorded.** Run `npm run eval -- --all`. The output shows deltas against the stored baseline. This matters because the workshop moves through rounds, starting from the baseline agent in `resources/agents/00-naive.agent.yaml` and continuing with agent files 01 to 04.

**You want to see the baseline scores again.** Run `npm run show-baseline`, which displays the stored baseline eval results at any point.